# Checking a tool's result against its schema before Claude sees it

When an MCP (Model Context Protocol) tool declares an `outputSchema`, a client can confirm that what came back matches it. The Rust client from the "Build an MCP client" tutorial (2026-07-28 docs version) compiles a validator from each tool's `outputSchema` when it connects, and it performs the check after a call succeeds and ahead of building the `tool_result` block for Claude. Calls the server rejects skip this step, because they go back to Claude as failed results. The check itself is one line in `process_query`, a call to `validate_tool_output`:

```rust
self.validate_tool_output(name, &tool_result)?;
```